**Q: What does the On-Call Kit's example suggest when the number of executed tests drops, or when every pipeline fails at once?**

The correlation table in `test-failures.md`, a fictional worked example in Anthropic's On-Call Kit, pairs each observation with a second condition. When the executed-test count dropped and a skip/filter config or flag changed in the window, it usually means the filter is over-matching and tests are being silently skipped. The step is to propose reverting the filter change and verify that the executed count recovers. When failures hit all pipelines simultaneously and a runner-image or shared-dependency update landed in the window, it usually means an environment regression rather than a test regression. The step there is to propose pinning the previous image.